Every time a graduate student reopens a thesis-formatting tool, it tells the agent to reinstall the typesetting packages and rebuild the working folder, just in case the pause wiped them.

Within the first 30 days, that step repeats work that Claude Managed Agents (beta) already saves. When a session goes idle, the service checkpoints its sandbox, the environment where the agent works. The checkpoint holds the full state: the filesystem, installed packages, and any files the agent created. A later `user.message` event resumes the session with all of it present.

The limit is 30 days counted from the sandbox's creation, and activity doesn't lengthen it. Past that point the files and installed tools cannot be recovered, and a resumed session starts from a fresh sandbox. The tool needs its setup instructions for students who return after that date, not on each visit.